**We turned on the Resumable Messages beta for our Claude batch requests. When a turn pauses, can I just resend the paused content synchronously like I did before?**

The procedure changes with that beta. When a Message Batches API request enables Resumable Messages and its result has `stop_reason: "pause_turn"`, meaning the turn didn't complete, you continue it in a later batch. That follow-up carries two things: the paused content and the result's resumption token. The choice between a batch or synchronous follow-up belongs to the ordinary `pause_turn` pattern.

With Resumable Messages, a `succeeded` result can be a paused turn, so check for pauses there. Resume promptly, since the resumption token can expire soon after the batch ends.